Nothing is ever deleted from the conversation in a smart-home troubleshooting agent: each sensor reading is appended and the full history goes back to Claude. The developer is about to write a counter that reports tokens left on each call.

No counter is needed. A task budget gives Claude an advisory token allowance for the agentic loop, and when the full uncompacted history is resent on every request, the server tracks the countdown itself. The optional `remaining` field should be omitted, because it serves clients that compact or rewrite their history. Decrementing it here would under-report the budget and make Claude stop early.

```python
client = anthropic.Anthropic()

with client.beta.messages.stream(
    model="claude-opus-5-6",
    max_tokens=128000,
    output_config={"task_budget": {"type": "tokens", "total": 64000}},
    messages=[
        {"role": "user", "content": "Find out why the hallway lights flicker."}
    ],
    betas=["task-budgets-2026-03-13"],
) as stream:
    response = stream.get_final_message()
```

This uses the Anthropic Python SDK, and task budgets are in beta.